**The closed-call check: two signs, two moments**

The closed-call check in a Claude Managed Agents client decides whether a custom tool call, which your application would execute, should be skipped. Either of two signs marks the call as closed: a result exists that your client did not send, or the call's thread has ended. Apply the check after you approve a call, before running the tool, and again when you reconnect to a paused session.